`HEADERS` is a Bash array of four common headers for Claude Managed Agents (beta) cURL calls, expanded as `"${HEADERS[@]}"`:

```bash
HEADERS=(
  -H "Content-Type: application/json"
  -H "x-api-key: $ANTHROPIC_API_KEY"
  -H "anthropic-version: 2026-10-21"
  -H "anthropic-beta: managed-agents-2026-04-01"
)
```

Every session and agent call reuses it: interrupt, get, list, delete and create. The three file calls, which upload, list and download under `/v1/files`, do not. Each of them writes out its own `-H` lines, and `Content-Type: application/json` is in none of the three.